# Design note: planning an EFS bucket's lifecycle on Claude Platform on AWS

Enterprise Frontier Safeguards (EFS), which is in beta, can write a workspace's Sealed Safety Data to customer-owned storage, such as an Amazon S3 bucket that you run and that Anthropic reaches through IAM roles. Organizations on Claude Platform on AWS need to plan for three differences.

**Replacing the bucket starts with a conversation.** The move has two stages: create and connect the new bucket, then select it and save in every workspace that uses the old one. On Claude Platform on AWS, ask your Anthropic account team before you begin.

**Draining has no delete step to end it.** A bucket that has been taken off all of its workspaces is listed as **Draining** under **Storage destinations** in the Claude Console. While that status shows, the bucket and Anthropic's access to it have to stay. On other setups, deleting the storage destination ends **Draining**, and Anthropic's access comes off only after that delete finishes or the account team says so. On Claude Platform on AWS, a storage destination that a workspace has used can't be deleted, so the bucket stays **Draining**. Plan to keep both the bucket and Anthropic's access to it.

**A successful save proves less.** If a bucket's IAM roles have been removed, it must not be selected for a workspace until the roles are back. On Claude Platform on AWS, Anthropic doesn't check a **Draining** bucket before the save, so the Console can accept the selection although Anthropic is unable to write to the bucket. The same gap exists on any setup whose roles have fixed names, such as `anthropic-efs-ingest`.